The stop known as an `exhausted` error from outside a model request can come at a thread's restart in Claude Managed Agents (beta) sessions with async tools. It is a `session.error` event whose `retry_status` has the type `exhausted`, and it can occur while the server starts to run any thread again, not only the primary one. That moment can fall right after your answer or message. The thread then goes idle, and its idle event has either `requires_action` or `retries_exhausted`, depending on the state that the thread was in.